**Which cap applies to whom, and who changed it?**

*We have org, group, and user caps layered on our Claude apps gateway. I want to see the cap each person really ends up with, and separately a history of admin edits. Are there endpoints for that?*

There are two, both in the gateway's admin API. `GET /v1/organizations/spend_limits/effective` returns the resolved cap and to-date spend per principal (a developer, identified by OIDC `sub`) per period. Without a `user_ids[]` filter, it lists only principals with recorded spend.

`GET /v1/organizations/spend_limits/audit` returns the trail of admin mutations, newest first, and accepts the query parameters `limit` and `after_id`:

```bash
curl -sS "https://claude-gateway.internal.example.com/v1/organizations/spend_limits/audit?limit=20" \
  -H "x-api-key: $GATEWAY_ADMIN_WRITE_KEY"
```